**Moving our Claude Fable 5.2 prototype from the Claude API over to Microsoft Foundry, and maybe Google Cloud later. Does each vendor rename the model?**

Not among those platforms. The identifier you already send on the Claude API, `claude-fable-5-2`, is also the model ID on Microsoft Foundry. On Google Cloud it stays the same again, for both Claude Models on Google Cloud (Google managed) and Claude Models on Google Cloud (Anthropic managed). A single constant holding `claude-fable-5-2` covers the model name on all four.

Keep one exception in mind if your plans ever extend to AWS. Amazon Bedrock (bedrock-runtime) names Claude Fable 5.2 `global.anthropic.claude-fable-5-2`, whereas Claude Platform on AWS uses the plain `claude-fable-5-2`.